**Loud failures and quiet ones: Claude message classes in PHP and Ruby**

Splitting `MessageParam` into one class per role, as the PHP SDK for API version `2026-10-21` and Ruby SDK v2 do, breaks old code in two ways. Some lines raise an error, and others keep running with a different result. The second group needs a deliberate search.

**Loud**

In PHP, a parameter or return type declared `MessageParam` throws a `TypeError`, because no object has that class now. The repair lists the role classes:

```php
function send(UserMessageParam|AssistantMessageParam|SystemMessageParam $message): void {}
```

In Ruby, `clear_at` and `output_config` are defined only on `BetaSystemMessageParam`. A user or assistant message once answered `nil` to them, and v2 raises `NoMethodError`.

**Quiet**

Instance tests return false without complaint. That applies to `instanceof MessageParam` in PHP and to `message.is_a?(Anthropic::MessageParam)` in Ruby. A filter built on either comes back empty. Ruby's `grep` and `when Anthropic::MessageParam` still match.

Hash-style role lookups in Ruby also go quiet. For an instance built with `.new`, `message[:role]` yields `nil` and `to_h` omits `:role`, while `message.role` works. Both Ruby problems are fixed together:

```ruby
# Before
typed = messages.select { _1.is_a?(Anthropic::MessageParam) }
roles = typed.map { _1[:role] }

# After
typed = messages.grep(Anthropic::MessageParam)
roles = typed.map(&:role)
```

PHP's beta factory can discard input. `BetaMessageParam::with()` drops `clearAt` and `outputConfig` when the role is user or assistant, since `BetaSystemMessageParam` alone has those fields. Code that needs them must build a system message and take its enum from `BetaSystemMessageParam\ClearAt`, the replacement for `BetaMessageParam\ClearAt`.